The setup link for the Anthropic organization in Claude Models on Google Cloud (Anthropic managed) is sent to the contact email address entered during organization setup. If following the link brings up an account mismatch, choose **Log out and continue** and proceed with that contact address. The message that signals this situation reads "Signed in as a different account".